A data journalist wants to try letting Claude enlarge parts of a busy chart, and she has an empty notebook open with no idea what to install.

The Claude Cookbook zoom tool notebook builds a tool that crops a region Claude requests and returns it magnified, using the Anthropic Python SDK. Its setup begins with three packages:

```python
%pip install -q anthropic pillow matplotlib
```

The kernel may need a restart to use updated packages. The setup then includes these imports, creates a client and chooses the model:

```python
from anthropic import Anthropic
from PIL import Image as PILImage

client = Anthropic()
MODEL = "claude-fable-5"
```

The model is claude-fable-5. The notebook draws a dense six-series demo chart with matplotlib and passes it along as a PIL image, so she can test the tool on a chart whose true values are known exactly.